The tag index in the Zoom plugin's `contact-center.md` shows how many Zoom Contact Center API operations fall under each tag, a tag being a named group of endpoints. Queues is the largest with 35 operations. Users follows with 22, Address Books and Campaigns have 21 each, and Inboxes has 18. At the other end, Messaging and SMS each contain a single operation. The Zoom plugin is a partner-built plugin for Claude.